Chatbase, according to its listing in the Claude marketplace, is an AI customer support platform and AI agent builder aimed at customer service and customer experience. The listing says teams train AI chatbots on material they already own: their documents, their help center and their private data. Chatbase calls this collection of training material a no-code knowledge base. Claude reaches the platform through the official Chatbase MCP server and connector.